Amara, a workspace administrator at a marketing agency, exports details of files her colleagues attached in Claude. The column for Microsoft Purview labels is empty for older uploads and for every file from a project, and her spreadsheet marks all of them "unlabeled."

That marking is wrong. In the Claude Compliance API's Get file metadata response (`GET /v1/compliance/apps/chats/files/{claude_file_id}`), `purview_sensitivity_labels` is null when no answer is available. One example cause is that Anthropic had not enabled the field for the organization when the file was uploaded. The field is also always null for a project file.

A null therefore says nothing about whether the file carried a label. Only a `type` of `found` with an empty `labels` list means that the file had none. Amara relabels the null rows "no answer available."